A wholesale bakery's five best accounts are all independent hotels, and the owner wants more like them. She doesn't know whom to write to, and her template emails read like someone else wrote them.

Two skills (instruction sets for single tasks) in the Claude Small Business plugin handle this. The lead-finder skill finds new prospects that look like her best customers, with the right person to contact at each. The outreach-composer skill then writes outreach and follow-up emails that sound like her, personalized to each prospect. By default, outreach-composer uses Apollo or Clay, Gmail or Microsoft 365, HubSpot and Intuit Mailchimp.

The plugin needs a Pro, Max, Ultra, Team or Enterprise plan and can be added in Claude on the web or the desktop app. She can pick either skill after typing `/`, or write "find businesses like my best customers" and let Claude choose.